`shared/connector-neutrality.md` is a rule file in Anthropic's small-business plugin, kept in the anthropics/knowledge-work-plugins repository on GitHub. Its scope is plugin-wide: every skill, command, reference file and onboarding flow falls under it. The file presents the rule as Anthropic's positioning for the plugin and says it is "not a house preference." Under it, the tools a business owner already has determine which connectors get called, and the plugin never decides which vendor the owner should have.